**First multiagent setup here. I want one helper frozen at version 3, and I want the agent able to hand tasks to clones of itself. How?**

Both go in a `predefined_agents` list within the agent's `multiagent` argument in the Anthropic Terraform provider. An entry shaped `{ agent = { id = ..., version = ... } }` determines which version of that agent runs, in the subagent list and the workflow list alike, and a literal `version` stays pinned. A `{ self = {} }` entry lets the agent delegate to copies of itself.

```hcl
multiagent = { multiagent_20261001 = {
  subagents = { enabled = { predefined_agents = [
    { agent = { id = anthropic_beta_agent.helper.id, version = 3 } },
    { self = {} },
  ] } }
} }
```